**Q: I assumed the instrument-data-to-allotrope skill in Anthropic's bio-research plugin is only interesting if you work with lab instruments. Is that fair?**

Not quite. The skill does convert lab instrument files to Allotrope Simple Model (ASM) format, but it labels itself an example skill with a wider purpose. It is meant to demonstrate how skills can support data engineering tasks, and it names three: automating schema transformations, parsing instrument outputs and generating production-ready code. In its own words, "This pattern can be adapted for any data transformation workflow where you need to convert between formats or validate against organizational standards." A data engineer outside the lab can therefore read it, in the anthropics/knowledge-work-plugins repository, as a pattern to adapt.